`"pause_turn"` and `"tool_use"` are two `stop_reason` values that can leave a Claude API turn with server tools (tools Anthropic runs) unfinished, and each needs its own response. `"pause_turn"` reports that the server-side agentic loop paused during a long-running turn; the developer sends the paused response back unchanged. `"tool_use"` is the value when a server tool call is waiting beside a call to a client tool, one the developer's code runs; the developer executes the client tools and returns their `tool_result` blocks.